**`tools.custom` in `anthropic_beta_agent`**

`tools.custom` defines a custom tool in the `anthropic_beta_agent` resource of the Anthropic Terraform provider. Its schema has four optional attributes: `name`, `description`, `input_schema` and `permission_policy`. The `description` says what the tool does and is shown to the agent to help it decide when to use the tool. The `input_schema` has the type String and holds the JSON Schema that defines the tool's expected input parameters.

```terraform
tools = [{
  custom = {
    name              = "lookup_order"
    description       = "Looks up an order."
    input_schema      = "{\"type\": \"object\"}"
    permission_policy = { always_allow = {} }
  }
}]
```